Two calling styles exist across versions of the Anthropic PHP SDK. In v0.4.0 and earlier, request options went into one `$params` array. From v0.5.0, a streaming call to the Claude API passes them by name, as in `$client->messages->createStream(model: 'claude-opus-5-6', maxTokens: 64000, messages: [['role' => 'user', 'content' => 'Write a haiku']])`. Running the newer style against the older library fails, and the message that identifies this version mismatch is `Unknown named parameter $model`. Seeing it means the project's SDK needs to move to v0.5.0 or later.